Sending a heartbeat for a work item is a `POST` beneath a Claude Managed Agents environment, so `UpdateEnvironment` may seem like the right permission on Claude Platform on AWS. It isn't, and `GetEnvironment` doesn't help either. The heartbeat route, `POST /v1/environments/{id}/work/{work_id}/heartbeat`, shares an IAM action with the `/ack` and `/stop` routes beside it, with `POST /v1/environments/{id}/work/{work_id}`, and with the polling route `GET /v1/environments/{id}/work/poll`. All five need `ProcessEnvironmentWork`, which is one of the actions in the AWS managed policy `AnthropicSelfHostedEnvironmentAccess`.